A team that reaches Claude through Amazon Bedrock, Microsoft Foundry, Claude Platform on AWS, or Claude Models on Google Cloud (whether Anthropic managed or Google managed) can build browser and desktop agents there too. The change is the client: construct the SDK client for that platform instead of `Anthropic`, which targets the Claude API. On all of these, the Claude API included, the Python and TypeScript SDK browser and computer toolsets are in beta.